A member of a Claude organization can open a supported connected app for the first time and be connected without a sign-in screen or a consent step. This happens when the member has an account in that app, matched by email address, and when an admin has already enabled the feature responsible. Anthropic calls that feature Claude auto-connect.